`temporal-serverless` is a skill in the Temporal plugin for Claude that deploys and operates Temporal Workers on serverless compute. Its description names AWS Lambda as that compute and says the Workers are driven by the Worker Controller Instance, abbreviated WCI. The skill is meant for use when the user mentions terms such as "serverless worker" or "Temporal serverless".